**So I've built my first linked income statement, balance sheet and cash flow model, and I'm curious what usually goes wrong in these. What does the audit-xls skill list for that type?**

What you've built is a 3-statement model, and the audit-xls skill from the earnings-reviewer plugin in anthropics/financial-services lists four bugs specific to it. Working capital changes may carry the wrong sign. Depreciation may not match the PP&E (property, plant and equipment) schedule. The debt maturity schedule may not match principal payments. Dividends may exceed net income without explanation. Claude is directed to check for these at model scope, the whole-workbook audit, after identifying the model type.